**Losing the race for the token refresh lock**

A caller that fails to acquire `zoom:s2s-token:refresh` does not fetch a token itself in the token broker example of the Zoom plugin's distributed meeting fallback architecture reference. It pauses for 200 ms, looks at `zoom:s2s-token` once more, and accepts what it finds under a 30-second rule:

```ts
if (retryCached && retryCached.expiresAtMs - Date.now() > 30_000) {
  return retryCached.accessToken;
}
```

If the cached token is missing or has 30 seconds or less to live, `TokenBroker.getToken()` gives up with the error `token_refresh_lock_contention`.